`GET /v1/compliance/apps/code/artifacts/{artifact_id}/content?multi_file_format=zip` is the Claude Compliance API call that downloads a Claude Doc's text or a Claude Sheet's data. It is needed because the versions of a Doc or Sheet hold only the web page that displays them, not the text or data. For these two types, List Code Artifacts (`GET /v1/compliance/apps/code/artifacts`) returns an empty `versions` array and a null `published_version_id`.

```
GET /v1/compliance/apps/code/artifacts/{artifact_id}/content?multi_file_format=zip
```